**Q: Deleted a local scheduled task in Claude Code Desktop. Its folder is still in my home directory. Bug?**

That's expected behavior. Deleting a local scheduled task removes the task but leaves behind the folder containing its `SKILL.md` file, which is the file that holds the task's prompt. By default the folder is here:

```
~/.claude/scheduled-tasks/<task-name>/
```

If you set the `CLAUDE_CONFIG_DIR` variable, look under that directory instead, at `scheduled-tasks/<task-name>/`. Claude Code Desktop doesn't clear the folder for you when the task is deleted, so if you want it gone, delete it yourself.